A retailer's ticketing integration opens an issue for every failing security control in its Claude Enterprise organization. One ticket confuses the assignee, because the Security posture page shows that control as Passed. The integration reads the Compliance API's Security posture results endpoint, `GET /v1/compliance/organizations/{organization_id}/security_posture`, and files anything whose `rating` is `failed`.

That rating also reflects attestations, which are statements a person saves about a control. A control attested as Failed (`control_failed`) is rated `failed`. So is an automatic control whose check fails while a Completed attestation is in effect, and this is the case the page displays as Passed. A `failed` count from the API can therefore exceed the page's, with the `passed` count lower. Neither kind of attestation is shown in the response, where `attestation` is `null`. The Activity Feed records those kinds, so the integration can look there before opening a ticket.